A platform engineer at a logistics company, Kwame, is writing a Terraform module that inspects several settings of a Claude Tag channel in Slack. He would rather write one piece of logic than three, so he wants to know whether the instructions, the model and the reply behavior share a common shape.

They do. In the beta Anthropic Terraform provider, the `anthropic_beta_claude_tag_slack_channel` resource describes a Slack channel set up for Claude Tag. Under its `sources` attribute, `sources.instructions`, `sources.model` and `sources.reply_mode` each list the same six nested attributes:

- `default`
- `slack_channel`
- `slack_default`
- `slack_grid_channel`
- `slack_parent_channel`
- `slack_workspace`

All six are read-only in each of the three schemas. Kwame can therefore treat `sources.model.slack_workspace` and `sources.reply_mode.slack_workspace` as parallel paths, and the same holds for the other five names.